Did Anthropic personnel access your organization's data? The Compliance API can hold a record of that access, within the scope the feature covers, and the feature is called Access Transparency. If your company offers Enterprise Frontier Safeguards (EFS) on Claude Models on Google Cloud (Anthropic managed), Claude Platform on AWS, or Claude Platform, rely on the workspace-level rules written for such companies. Those override both the general rules for the feature and the EFS guide's step for checking Access Transparency at every point of disagreement.